Webhook endpoint registration can return a 403 or 404 error for a platform that offers Enterprise Frontier Safeguards (EFS) to its customers on Claude Platform. The first place to look is Anthropic's documented organization webhook errors. When nothing there accounts for the error, the platform asks its Anthropic account team.